Midway through a customer conversation, a concert-ticketing app tries to give its agent a second tool server, this one for seat maps. The session started fine with the first server, but nobody added the new address to the network settings.

Claude Managed Agents (beta) checks for this. In a `limited` cloud environment with `allow_mcp_servers` off, which is the default, every MCP server's host must be in `allowed_hosts`. Session creation is rejected when one is missing, and the same check runs when a session update changes `mcp_servers` (Java and PHP: `mcpServers`; C#: `McpServers`; Go: `MCPServers`).

The fix is to keep `allow_mcp_servers` off and list the seat-map server's host in `allowed_hosts`. Before doing so, the developer confirms that the company operates or trusts that server, because each listed host is also open to code running in the sandbox.